A support team lead named Marcus keeps twenty browser tabs open. His internal assistant, built on a Model Context Protocol (MCP) server, answers questions about ticket backlogs by sending a link to a separate dashboard page. By afternoon he can't remember which conversation produced which dashboard, or what question he had asked to get it.

Rebuilding that dashboard as an MCP App removes the problem. An MCP App is an interactive HTML interface that an MCP server returns and that the host application, for example Claude Desktop, renders in the chat itself. Because the app lives inside the conversation, it sits beside the discussion that led to it. Marcus no longer switches tabs, loses his place or hunts for the thread that held a particular dashboard. This context preservation is an advantage that a standalone web app shared by link can't match.